**`app.kubernetes.io/component=gateway`: the label for the old-pod check**

`app.kubernetes.io/component=gateway` is the label selector that lists the gateway pods of a Claude Enterprise MCP tunnel on a Helm install:

```bash
kubectl -n mcp-tunnel get pods -l app.kubernetes.io/component=gateway
```

Use it during a certificate authority (CA) replacement, after the rollout restart of `deployment/mcp-tunnel`, in each cluster. Wait until the rollout ends and the list shows no old pod. The command assumes the install uses the name `mcp-tunnel`.